Some properties of a plugin cause it to run on an SSH host with no hooks in a Claude Desktop remote session. Its origin can be the cause, when the user added its marketplace from a file or folder on the device. Its declarations can be the cause, when it lists dependencies or `userConfig` options. In one more case Claude Desktop omits the entire `hooks` directory from the copy, and the component responsible doesn't run on the host. That case is a plugin that has a mod.